A genealogy research assistant accumulates weeks of back-and-forth about parish records. Its developer wants to condense the history while the user is away from the keyboard, at a moment the app picks, so that nobody waits on it.

On-demand compaction in the Messages API fits this. It arrived on September 14, 2026, in beta on the Claude API, behind the `compact-2026-09-04` beta header. The steps are:

1. Send the messages to be condensed, with the beta header and the top-level `compaction` parameter.
2. Keep the signed `compaction` block that the API returns. It summarizes the messages that were sent.
3. On later requests, send that block first, in place of those messages.

The developer decides when to compact, and the compaction request can run in the background, so the app can start it during a quiet stretch.